**Worked example: bringing a dropped-connection problem to the MCP Financial Services Interest Group**

Marta is an engineer at a regulated financial institution. She builds a Model Context Protocol (MCP) client that submits orders through a tool call. In testing, the connection dropped just after an order was submitted, and she wondered what her client could establish about the result.

**Matching the problem to a group.** Her situation mirrors the question that the MCP Financial Services Interest Group (FSIG) uses to illustrate its auditability and operational control topic: once an order is submitted and the connection drops, what can the client establish about the outcome? FSIG is therefore a natural place to raise it.

**Getting in.** Because the group is open to anyone, Marta simply joins `#financial-services-ig` on the MCP Contributors Discord. Her background is one the group especially welcomes: a contributor from a regulated institution who can bring real-world deployment constraints and help drive proposals forward.

**At the meeting.** She describes what she saw, and the conversation runs freely. FSIG's default approach is to look first at how existing MCP primitives and publicly shareable industry patterns address a problem, so the discussion begins there.

**When it gets technical.** Suppose a protocol gap remains and the talk turns to detailed design. At that point the Facilitators, who lead FSIG, help route the detailed technical work to an MCP Working Group (WG). FSIG does not substitute for a WG's technical decision-making and delivery role, although its exploratory solutions may inform WG work.